An audit log export from the Enterprise Admin Console has two time limits. The dates that an Owner or Primary Owner chooses must lie within the past 180 days, so older events can't be selected. The export is then delivered by email as a download link, and that link expires after 24 hours. The download is a zipped CSV file of organization events such as invitations, role changes, and group changes.